"Claude Opus 4.x" is the `display_name` of a model group in the example organization response of the Claude Rate Limits API. A model group lets several model versions share a single set of limits. This one lists five model strings, all counted against the same `requests_per_minute`, `input_tokens_per_minute` and `output_tokens_per_minute` limiters.

```json
"models": [
  "claude-opus-4-5",
  "claude-opus-4-5-20251101",
  "claude-opus-4-6",
  "claude-opus-4-7",
  "claude-opus-4-8"
]
```